**Q:** If I skip the path list when creating a Claude Tag Bundle credential, does it apply to nothing or to everything? And what can't I skip?

**A:** Leaving out `path_prefixes` means every path gets the credential. It's an optional list of strings, and the only optional field in the Claude Tag API's add request (beta, Claude Enterprise only). The required three are `display_name` (a string), `allowed_hosts` (a list of strings naming the hosts that get the credential), and `auth` (an object with the secret and settings for one credential type). This body narrows the paths:

```json
{
  "display_name": "Reports service",
  "allowed_hosts": ["reports.example.com"],
  "path_prefixes": ["/v2/reports"],
  "auth": {"type": "basic", "username": "YOUR_USERNAME", "password": "YOUR_PASSWORD"}
}
```

Should the API refuse any one of these fields, it stores nothing at all.